On a family-history site, members chat with Claude about their ancestors, while a background script summarizes newly scanned parish records that nobody opens until days later. Both kinds of request are sent the same way and billed at the same rate.

The summaries belong on the Batch API. It takes 50% off every token of a request, and cached tokens get the discount too. The trade is timing: results arrive any time within 24 hours, so the script cannot count on a quick answer.

The sorting rule is whether anyone is waiting on the response. Nobody waits on a record summary, so the developer routes those requests through the Batch API. A member mid-conversation is waiting, so chat requests stay on the interactive path.